Librarians in a county library system use a cataloging helper that calls Claude through Microsoft Foundry (hosted on Anthropic). The developer wants the cataloging rulebook stored once and reused, and wonders whether an agent working in its own sandbox could pick up the same stored copy.

Storing and reusing is the job of the Files API, which returns a `file_id` for each upload. On Microsoft Foundry (hosted on Anthropic), the Files API is listed for a single API: the Messages API, Available for all models. Managed Agents is not listed for it on this platform.

The helper therefore refers to the rulebook's `file_id` in a `document` block of its Messages API requests, with whichever model it uses. The sandbox idea belongs on a platform where the Files API supports Managed Agents: the Claude API, Claude Platform on AWS, or Claude Models on Google Cloud (Anthropic managed).